**Q: I'm building my first MCP server, and every example I've seen has a tool hand back a string. What else can a tool send back, if anything?**

Tools can return more than strings. The tool-design reference of the `build-mcp-server` skill, in the `mcp-server-dev` plugin of anthropics/claude-plugins-official, lists five content types for an MCP tool result: `text`, `image`, `audio`, `resource_link` and embedded `resource`. The default is `text`, which has the shape `{ type: "text", text: string }`. Of the other four, `image` suits screenshots, charts and diagrams, and `audio` suits TTS output and recordings. A `resource_link` is a pointer that the client fetches later, whereas an embedded `resource` inlines the full content in the result itself.